Fetching a single day of Claude Code analytics from the command line takes a date in `starting_at`, an optional page size in `limit`, and two headers: the API version and an Admin API key in `x-api-key`.

```bash
curl "https://api.anthropic.com/v1/organizations/usage_report/claude_code?\
starting_at=2025-09-08&\
limit=20" \
  -H "anthropic-version: 2026-10-21" \
  -H "x-api-key: $ANTHROPIC_ADMIN_KEY"
```

Here the day is 2025-09-08 and the page size is 20 records. The endpoint that cURL is calling is the Claude Code Analytics API.